**Q: Which patents does the utility workflow in ip-legal's infringement-triage skill cover?**

It assumes the asserted patent is a utility patent, meaning its number has no `D`, `RE` or `PP` prefix. In this skill from Anthropic's claude-for-legal repository, those prefixes mark a design patent, a reissue patent and a plant patent, and Claude checks the number first. If the D-number design patent branch applies, as it would for `D712,345`, the skill tells Claude to stop before the utility workflow, so no claim chart or element-by-element mapping gets built. A reissue is treated as the utility patent it reissued, with reissue-specific defenses flagged. A plant patent is routed to plant-patent counsel, and the skill does not analyze it.